**Ordering and identifying Claude Code telemetry events**

To put Claude Code's OpenTelemetry events from one process in order, use the counter that each process maintains for this purpose, exported as `event.sequence`. The time of an event is given in ISO 8601 format by `event.timestamp`, and its kind by `event.name`. These three fields, plus the full set of standard attributes, are shared by the plugin metrics event (`hook_plugin_metrics`), the conversation compaction event (`compaction`), the finished-subagent event (`subagent_completed`), and the session quality survey event (`feedback_survey`).